A customer support widget treats the first part of every streamed reply as reasoning and tucks it into a collapsed box. On some questions the whole answer ends up hidden in that box, and the customer sees nothing.

The widget's requests to the Claude Messages API use adaptive thinking, set with `"type": "adaptive"` in the `thinking` parameter. In this mode Claude determines whether to think, so a streamed response may have no thinking block. When Claude does think, the thinking block streams before the text block, for example thinking at index 0 and text at index 1.

Position alone is therefore an unreliable guide. The widget should check the `type` of the `content_block` in each `content_block_start` event. It can open the collapsed box for `thinking` and write to the visible answer area for `text`.